**What `codeSessionRetentionDays` leaves in place**

`codeSessionRetentionDays` deletes idle Code sessions in Claude Desktop on 3P (third-party mode only, since version 1.52386.0), but several things fall outside it. Examples of what it keeps are sessions that are running or on screen, sessions belonging to another computer login or organization ID, and prompt history and shell snapshots. SSH and WSL sessions are kept as well, unless the separate key `codeSessionRetentionIncludeSshAndWsl` brings them into the deletion.